A buyer asks for a price at 50 pieces, and the account manager remembers that the last job took 25 hours for 200. Dividing gives 0.125 h/pc, which looks like an easy answer.

The `quote-build` skill in Anthropic's Claude for Manufacturing plugin does not do that division. Setup is a cost per job and run is a cost per piece, and the skill keeps them separate at every rung of its hours ladder, the ranking of where machine hours come from. A lumped total has an unknown split, which the skill states, and it is never re-amortized, because nobody knows how much of the 25 hours was setup.

For quantity-break arithmetic, the skill uses the highest rung that does carry a setup and run split. The lumped 25 hours is shown beside it at the quantity it came from, 200 pieces.